To shorten a Claude API conversation, keep its recent turns, and still have their `thinking` blocks verify on replay, a harness can place those turns behind an on-demand compaction block. A purely client-side sliding window or keep-tail compaction cannot achieve this, because it alters the history that preserved thinking's prefix check examines. A window that merely discards old turns also has to change: it needs to summarize them. On-demand compaction is a beta capability, turned on with `compact-2026-09-04`.